# Field guide to warnings and blocked starts in Claude Code 2.1.354

Claude Code 2.1.354 (December 21, 2026) began surfacing several conditions. Each entry gives the trigger, where it shows and how to respond.

### `MEMORY.md` is too large
- **Trigger:** auto memory's `MEMORY.md` exceeds its load limit, which is 200 lines or 25KB.
- **Where:** a warning at start-up, plus a line in `/status`.
- **Response:** bring the file back under the limit.

### The conversation is open elsewhere
- **Trigger:** resuming a conversation in a terminal while the desktop app or a second terminal still has it open.
- **Where:** a notice on resume.
- **Reason:** neither side can see the work done in the other.

### Prompt caching is off
- **Trigger:** `DISABLE_PROMPT_CACHING`, or a variable for one model such as `DISABLE_PROMPT_CACHING_OPUS`.
- **Where:** the VS Code extension.
- **Response:** dismiss the warning if the variable was set on purpose.

### Claude needs you
- **Trigger:** Claude is waiting on you while you are in another window.
- **Where:** a system notification from the VS Code extension's new look.
- **Condition:** it is optional, so turn on `claudeCode.systemNotifications` to receive it.

### The session doesn't start
- **Trigger:** `forceLoginOrgUUID` is in force together with `forceRemoteSettingsRefresh`, and the login belongs to another organization. Some such sessions no longer started after this release.
- **Response:** run `claude auth logout`, then `claude auth login`.